# Design note: who stops a helper agent

Background agents need a defined way to end. The Claude Cookbook's async multi-agent orchestration recipe, written for the Anthropic Python SDK and `asyncio` with `claude-opus-4-8`, runs each helper as an `asyncio` task around `run_agent`, its tool-use loop. Both of its patterns stop a running helper by cancelling the task and then awaiting it, but different parties make the call.

In the fixed N-agent team, the host code decides. The run is over when the lead agent finishes, and a `finally` block clears away the helpers:

```python
finally:
    for t in helper_tasks:
        t.cancel()
    await asyncio.gather(*helper_tasks, return_exceptions=True)
```

In the async subagents pattern, the lead can also dismiss helpers in the middle of a run. This relies on how they were created. Each got a name from `hub.new_name()` (helper1, helper2 and so on, registered in the `Hub` that tracks inboxes and statuses), and its `asyncio.create_task(run_agent(...))` handle went into a `helpers` dict. The custom `kill_subagents` tool looks names up there. Its required `subagent_ids` input is an array holding at least one string.

```python
async def _kill(block):
    killed_ids, to_await = [], []
    for sid in block.input["subagent_ids"]:
        if sid in helpers and not helpers[sid].done():
            helpers[sid].cancel()
            hub.status[sid] = "done"
            to_await.append(helpers.pop(sid))
            killed_ids.append(sid)
    await asyncio.gather(*to_await, return_exceptions=True)
    return f"cancelled: {', '.join(killed_ids)}" if killed_ids else "no matching active helpers"
```

The handler skips unknown names and finished tasks. A cancelled helper is recorded as "done", and when nothing qualified the lead reads "no matching active helpers".

Only the lead holds this tool. Helpers start with `tools=[SLEEP, *BASE_TOOLS]` and `extra_dispatch={"sleep": dispatch_sleep}`, which covers a placeholder `sleep` tool with its handler plus `send_message` and `wait_for_message`. They have no tool for spawning helpers, checking helper status or cancelling a peer.